**Before and After Claude Code at Money Forward**

Anthropic's case study of Money Forward, a Japanese financial software company, allows a comparison of four engineering activities before and after the company adopted Claude Code.

| Activity | Before | With Claude Code |
|---|---|---|
| Code migration | Earlier AI tools hit a wall because they understood only single projects within one IDE | Claude Code navigated the full context across languages and repositories |
| API endpoint implementation (Public API Initiative) | An endpoint took 2 days | An endpoint took 5 hours, described as a 70% reduction |
| Onboarding for Cloud Accounting Plus | New members spent hours troubleshooting, and senior engineers were pulled from their work | A simple `/onboarding` command guides new members interactively |
| Developers' role in the Public API Initiative | Developers wrote the code | Developers direct it by planning architecture, reviewing output and making judgment calls |

In the Public API Initiative, Claude Code generated approximately 80% of the implementation code.

The automated onboarding system handles frontend, backend and end-to-end repository setup. It mattered for Cloud Accounting Plus, one of Money Forward's fastest-growing products, because its development team had expanded from Tokyo and Kansai to include teams in India and Vietnam.

Pull request (PR) review involved a different kind of comparison. Money Forward built an internal template, based on its style guide, to integrate Claude Code into PR workflows, and then it tested several options side by side. Teams consistently rated Claude Code's reviews the most useful. Because developers could fix issues ahead of human review, overall PR quality rose and reviewers' jobs became significantly easier.